**Our team has three MCP servers and is building on Claude Managed Agents. Will we have to write the loop that relays tool calls to them?**

No relay loop is needed for MCP tools. In Claude Managed Agents, MCP tools (`mcp_toolset`) are the capabilities that connected MCP servers expose, and Anthropic's orchestration layer runs them. Custom tools are the kind where your application handles the call and sends back the result.

Your part is granting access, which works per server via the toolset. With three servers, you decide for each one whether the agent gets its capabilities. MCP tools are also separate from the prebuilt Claude Agent tools such as `bash` and `read`, which come from `agent_toolset_20260401`.